# Review checklist for files from the k12-check-for-understanding skill

Use this list to compare a student handout and teacher guide against the templates in `references/output.md` of `k12-check-for-understanding`, a math formative-check skill in Anthropic's `anthropics/k12-teacher-skills` GitHub repository.

**Document shell, both files**
- The file begins with `<!DOCTYPE html>` and `<html lang="en">`.
- The head has `<meta charset="UTF-8">`, a viewport meta and a `<style>` block.
- The handout's title is `CFU: [Topic]`, and its styles are the base and student rules.
- The guide's title is `CFU: [Topic] — Teacher Guide`, and its styles are the base and teacher rules.

**Figures**
- Each figure is an inline `<svg>` carrying `role="img"`.
- In the template's first item, `aria-labelledby="i1-t i1-d"` matches a `<title id="i1-t">` and a `<desc id="i1-d">`.
- The title uses the terms in which the item is read, and the description is detailed enough for working the item without the picture.

**Meta block in the guide**
- There are exactly six rows, ordered Standard, Grade, Rigor, Learning goal, Prerequisite standards, Leads to.
- Standard shows the CCSS code and the standard's language verbatim from the retrieval.
- Rigor reads Conceptual, Procedural, Application or Mixed.
- Prerequisite standards lists 1–3 codes with a short gist apiece, and Leads to lists 1–2 codes.
- Row contents agree with `references/math.md`.

**Prose in the guide**
- Fields read as teacher notes and not as assessment specs.
- Every sentence has one thought, runs under about 35 words and makes the student its subject.
- Plain wording leads, with any technical term after it in parentheses.

**Closing box**
- "What to look for across responses" is 2–3 sentences, asset-based and grounded in the coherence map.
- It separates a shared pattern that points to a single prior-grade gap, to which those students can all be routed, from scattered on-grade confusions that each need their own handling.